**Q: Notebook feedback in claude-cookbooks' `review-pr-ci`: by cell number, or something else?**

Something else. For Jupyter notebooks, the `review-pr-ci` command in the anthropics/claude-cookbooks repository tells Claude to reference code snippets instead of cell numbers. Its guideline gives this example wording: "in cell with `data = pd.read_csv(...)`". The review template, which Claude fills in before posting the pull request review to GitHub, shows the same pattern in its actionable feedback list:

```markdown
- [ ] `notebook.ipynb` (in cell with `some_code = ...`) - Description
```

A notebook item therefore names the file and quotes a piece of code from the relevant cell. By contrast, the template's example for an ordinary Python file uses a file name and line number, `file.py:42`.